**Build or adopt: tool search for an MCP host**

Domain-specific ranking, access-control filtering and similar specialized retrieval logic are reasons to write a custom tool search for a Model Context Protocol (MCP) host. So is working with a model provider that has no tool search of its own. Outside those cases, check the provider's documentation first, because some providers support the feature natively, Anthropic and OpenAI among them. Where it exists, this built-in tool search may be preferable to a custom one.